**Full viewer versus lite builder: depth of output**

`build-report.mjs` (the full viewer) and `build-report-lite.mjs` (the lite builder) both report on a `/claude-api hillclimb` flow, the claude-api skill's loop for improving an app against an eval. They differ in how much they show.

- Full viewer: a self-contained `report.html` in the flow directory, with an exec-summary table, trend charts, side-by-side transcript comparison and the per-round diffs.
- Lite builder: a summary table, plus per-case rows that give the primary metric per round and link to each trace file.